Maintainers of an open-source job scheduler let their coding agent hand work to clones of itself. Every clone carries the same generalist instructions and the same tools, whether it is hunting race conditions or writing tests.

When sub-tasks call for different skills, a Claude Managed Agents multiagent session (beta) should use dedicated specialists. Each gets its own model, a narrow `system` prompt and only the tools it needs. The lead's roster, its list of agents to delegate to, names them by ID next to `{"type": "self"}`. In the Python SDK:

```python
reviewer = client.beta.agents.create(
    name="Concurrency reviewer", model="claude-sonnet-5-6",
    system="Review only the files you are pointed at for concurrency bugs.",
    tools=[{"type": "agent_toolset_20260401",
            "default_config": {"enabled": False, "permission_policy": {"type": "auto"}},
            "configs": [{"name": n, "enabled": True} for n in ("read", "glob", "grep")]}],
)
test_writer = client.beta.agents.create(
    name="Test writer", model="claude-sonnet-5-6",
    system="Write and run focused tests. Do not edit non-test code.",
    tools=[{"type": "agent_toolset_20260401",
            "default_config": {"enabled": True, "permission_policy": {"type": "auto"}},
            "configs": [{"name": n, "enabled": False} for n in ("web_fetch", "web_search")]}],
)
multiagent = {"type": "multiagent_20261001",
              "subagents": {"type": "enabled",
                            "predefined_agents": [reviewer.id, test_writer.id, {"type": "self"}]},
              "workflows": {"type": "enabled"}}
```

Pass `multiagent` when creating the lead, and tell it in its `system` prompt when to start a workflow run for work with many pieces.